**Q: New to Claude Tag here. Some error messages mention a "Bundle Domain". What is that, and which HTTP statuses should my error handler expect?**

"Bundle Domain" is the name that error messages use for a Bundle's domain entry, an entry that allows or blocks requests to hosts. In the Claude Tag API, which is in beta and limited to Claude Enterprise organizations, domain errors come from requests that change those entries.

Expect status `400` for all but one. The `400` group includes `domain_read_only`, `domain_limit_exceeded`, and `credential_host_restricted` on a domain entry. The exception is `domain_already_exists`, which has status `409`. Since several causes share `400`, have your handler read `error.details.error_code` to tell them apart.